The dashboard lookup in the Claude for Manufacturing plugin is a three-step search that a skill repeats on every run. It first calls `Artifact` action `read` on the URL stored in the `## Dashboards` line of the Open work page, and a working read identifies the dashboard. If no URL is stored, or the stored one no longer opens, the skill calls `list`, matches the fixed title exactly and writes the URL it finds back to that line. A new dashboard is created only when both searches come up empty. The lookup exists because scheduled runs start in a fresh session that remembers nothing from earlier runs.